A deploy job for a ferry-timetable assistant syncs its agents to Claude Platform with `ant`, Anthropic's command-line tool. No person signs in, so the job uses Workload Identity Federation, the method intended for CI, servers and containers. The federation rule needs a workspace ID, and the developer exported `ANTHROPIC_WORKSPACE_ID` in the job's environment, expecting that to cover it.

That variable never reaches the exchange. When `ant` runs without a profile (a named set of saved settings), it doesn't pass `ANTHROPIC_WORKSPACE_ID` along. The working setup has two parts: a federation profile with its `workspace_id` key set, and `ANTHROPIC_PROFILE` set to that profile's name.

```sh
export ANTHROPIC_PROFILE=ferry-deploy
ant auth status
```

`ant auth status` shows which credential source and profile won. Leave `ANTHROPIC_API_KEY` and `ANTHROPIC_AUTH_TOKEN` unset in the job, since either one outranks a profile named this way.